**A crash when the agent stops early**

Tomás built a release-notes bot. Most days it works, but occasionally his code fails with a `NoneType` error when it trims the final text.

His bot uses the Python Agent SDK, whose `ResultMessage` has a `subtype` field that decides which other fields are filled. The five possible values are `"success"`, `"error_during_execution"`, `"error_max_turns"`, `"error_max_budget_usd"` and `"error_max_structured_output_retries"`. Python uses a single dataclass for all five variants, so every attribute exists on every result, and those that don't apply to the returned subtype hold `None`. On a run that ends with `"error_max_turns"`, for instance, `result` is `None`, which explains his crash. He should branch on `subtype` before touching the other fields.

```python
def handle(msg):  # msg is a ResultMessage
    if msg.subtype == "success" and not msg.is_error:
        return (msg.result or "").strip()
    raise RuntimeError(f"Run ended with {msg.subtype}")
```